Claude appealed to Brian Impact Foundation's project director, Soomin Syd Kim, for two reasons when she was selecting a large language model (LLM): Anthropic's focus on safety and the model's own capabilities. In Anthropic's case study she singled out one capability. "Claude's long context window was significant for us because we process a lot of news articles," she said.